**Design Note: Three Functions for a Claude Eval Pipeline**

*Context.* A team wants to evaluate a prompt by running a dataset of test cases through Claude and collecting structured results. The design below comes from the Claude Academy course "Building with the Claude API" and is written in Python.

*Structure.* The work is split by scope, with one responsibility per function.

| Function | Scope | Responsibility |
|---|---|---|
| `run_prompt(test_case)` | One prompt | Merges the test case with the template and returns Claude's output |
| `run_test_case(test_case)` | One test case | Calls `run_prompt`, then grades the result |
| `run_eval(dataset)` | Whole dataset | Calls `run_test_case` for each case and gathers the results |

*Why such a small design is enough to start.* A pipeline that feeds a dataset to Claude and gathers structured results already does most of what an eval pipeline does, and it is the base on which most AI evaluation systems are built. The harder work lies in three areas of detail.

1. **Better prompts.** The template lives in `run_prompt`.
2. **Sophisticated grading.** The scoring step lives in `run_test_case`.
3. **Performance optimizations.** The loop over the dataset lives in `run_eval`:

```python
for test_case in dataset:
    result = run_test_case(test_case)
    results.append(result)
```

*Expected run time.* The simple version is not instant. A full dataset can take around 30 seconds to process even with Claude Haiku, so the team should allow for a wait on the first run and treat optimization as later work.